`throw new ToolError(...)` inside `run`, the function that carries out a tool's work in the Anthropic TypeScript SDK's beta tool helpers, sends the failure back to the model. The constructor argument has to be a string or text blocks, since the Claude API rejects an error result with other content. Throwing a plain `Error` also works in its own way: its message is converted to a text content block.

```typescript
import { ToolError } from "@anthropic-ai/sdk/resources/beta/messages";

// Inside run; takeScreenshot is the application's own function
const result = await takeScreenshot(input.url);
if (result.error) {
  throw new ToolError(`Failed to load page: ${result.error}`);
}
```